Dmitri freelances for a restaurant group and is building a recipe lookup assistant on the Claude API. He has saved the key for his text-to-numbers service in a `.env` file and installed its library, but he hasn't worked out the opening lines of Python that connect the two.

He is setting up the VoyageAI client. VoyageAI is the recommended provider of text embeddings, which are numerical representations of meaning, as Anthropic doesn't currently generate them. The Python setup imports `load_dotenv` from `dotenv` and imports `voyageai`, calls `load_dotenv()` to load the `.env` file, and then creates the client:

```python
from dotenv import load_dotenv
import voyageai

load_dotenv()
client = voyageai.Client()
```

The `.env` file holds `VOYAGE_API_KEY="your_key_here"`, with the key from his separate VoyageAI account. Dmitri can now call `client.embed` on his recipe text.